Test results for "Communicating clearly," the system prompt text Anthropic suggests for self-contained, plainly written reports, showed three effects on Claude Fable 5.2. On agentic tasks, final reports became less dense and contained fewer semicolons. On workflow automation tasks, sentences also got shorter. The text can be extended to suit a use case, for instance with instructions about report length or a request that the model include particular details.